A shopping assistant compares laptops by sending Claude four spec sheets at once. Its interface must label each statement with the sheet it came from, and the developer has been guessing by matching product names in the answer.

Citations on the Claude API makes the guess unnecessary. With `citations.enabled=true` on every sheet, each citation identifies its source through a document index. That index is 0-indexed according to the list of all documents in the original request, so 0 is the first sheet sent and 3 is the fourth. The count spans all messages in the request, which matters if a shopper adds a fifth sheet later in the conversation. The developer can keep an ordered list of the documents sent and use the index to look up the right label.